Three admins share responsibility for Claude at an engineering consultancy. One of them returns from vacation and learns that a colleague ran a script to clear the backlog of employee asks while he was away. He wants to see what that script changed.

The place to look is the compliance activity feed. Every change made through the connector endpoints of the Claude Admin API is recorded there. That covers approving a connector request, denying one, setting a block on a connector, and removing a block. Since his colleague's script made its changes through the API, each of them is recorded on the feed.

Anthropic described this in the Claude changelog on December 9, 2026. The connector endpoints are in beta on Enterprise plans, and HIPAA organizations aren't included.